**Values of `organization_installation_preference`**

`organization_installation_preference`, the Plugins API field for a Plugin's organization-wide installation setting, takes one of four named values: `required`, `auto_install`, `available` or `not_available`. If the stored value is one the API does not yet name, it is returned as stored. The field is null for a member-owned Plugin, because such a Plugin has shares instead. Access to the Plugins API is restricted to Claude Enterprise organizations; Claude Console organizations and those with HIPAA readiness enabled are excluded.